**Reviewing the Claude Science desktop app's telemetry. Can error reports leak file names or chat text, and is there an off switch?**

Usage telemetry and error reports from the Claude Science desktop app carry no conversation content, file contents, or file names. What they do carry is app, device, and timing data, and telemetry events also include account and organization identifiers. A device setting turns telemetry and error reports off, and the same setting turns off feedback. There is no organization setting for telemetry. This traffic is separate from requests to Claude, which do carry the conversation. The standalone app has closed, and Claude Science is now in Claude.